Over a few months, Dana, a data engineer, has tuned Claude Code to her liking: a release checklist, an isolated helper that analyzes logs, and a linter that runs after edits. Three colleagues now want the same arrangement, and she would rather hand over one package than explain each piece.

A plugin fits this need. Many Claude Code customizations can be bundled as a plugin to share a coherent setup across teammates or projects. Anthropic's June 18, 2026 article on steering Claude Code names skills, subagents, hooks and output styles, and suggests bundling once a few of them are working.

Dana's pieces match that list. The checklist is a skill (a procedural workflow), the log helper is a subagent (an isolated assistant for side tasks), and the automatic linter is a hook (automation fired on a lifecycle event). She can bundle all three as a plugin.